**Worked example: three login errors in one afternoon with Claude Code**

Priya tries to start a Claude Code cloud session and gets this line:

```text
Claude login not accepted · Run /login, then try again
```

The server answered her request to create the session with a 401. It didn't accept the Claude login that her machine sent, which usually means the login expired or was revoked. Had the server given its own reason, that reason would have formed the first part of the line. She runs `/login`, finishes the sign-in, and starts the session again.

Later, on a second machine where she had signed in with the "Anthropic Console account" option, she asks Claude Code to publish an artifact. The publish is refused with a message that begins `Artifacts need a claude.ai login`. The Console option doesn't provide claude.ai credentials, so the session has no login that it can use for artifacts, and reading an artifact would be refused for the same reason. She runs `/login` again and selects **Claude account with subscription**.

Her colleague Tomás hits the artifact error as well, but his message says that the credential is injected by the session's host environment. He can't change the credential in that session, so he starts a session that is signed in to claude.ai.

Both keep in mind that the login isn't the only condition. Artifacts have further requirements, such as plan, model provider, and organization policy.